Conditional compilation means some code in the official C# SDK for the Claude API exists only for one target, and both branches of each `#if` need testing. The libraries target modern .NET plus `netstandard2.0`, which is why contributors must build with a .NET SDK no older than the newest target framework. One test run uses .NET. The other, on Windows in CI, covers the `netstandard2.0` build of anthropics/anthropic-sdk-csharp, and that second run targets `net472`.